A Lead or Facilitator who needs a charter structure to copy for an MCP (Model Context Protocol) group can follow the link from the Working and Interest Groups page or look under the Community → Governance navigation group. The reference implementation of SEP-2149, the Final group governance SEP created on 2025-01-15, registered both pages under that group in `docs/docs.json`. The template itself, Part 2 of the SEP, is the file `docs/community/charter-template.mdx`.